A backend engineer who avoids the mouse wants to know whether a project tracker could be driven entirely from the keys. Scenario 10 of the Canopy `BUILD_PLAN.md`, which specifies a JIRA-like app in the archived anthropics/riv2025-long-horizon-coding-agent-demo repository, tests these shortcuts in Canopy:

- `?` opens the keyboard shortcuts reference.
- Escape closes a modal or panel.
- C creates an issue, and Cmd+Enter submits it.
- G then B goes to the Board.
- Arrow keys move between cards.
- Enter opens the issue detail.
- M assigns the issue to the current user.
- `/` focuses the filter input.
- Cmd+[ collapses the sidebar, and pressing it again expands it.

The tester presses them in sequence and finishes by verifying that all of them work correctly.